A user who asks to "write a runbook", "create a README" or "document this" is using wording that triggers a particular skill in the Engineering plugin from anthropics/knowledge-work-plugins. So is someone who says "write docs for" or "onboarding guide", or who needs help with technical writing of any form, whether API docs, architecture docs or operational runbooks. The skill these requests reach is `documentation`.